**Q: We've pooled samples from several batches. A colleague says that veloVI has no way to account for that and that we must run each batch separately. Is that so?**

That isn't what Anthropic's guidance shows. The veloVI reference in the scvi-tools skill of the bio-research plugin gives a batch-aware version of RNA velocity for multi-batch data, in which the batch is included in the model. The change is one extra argument, `batch_key="batch"`, at setup:

```python
scvi.model.VELOVI.setup_anndata(
    adata,
    spliced_layer="spliced",
    unspliced_layer="unspliced",
    batch_key="batch"
)

model = scvi.model.VELOVI(adata)
model.train()
```

After that, the model is created with `scvi.model.VELOVI(adata)` and trained with `model.train()`. The same reference lists not handling batch effects as a limitation of the traditional methods, velocyto and scVelo.